A ferry operator's infrastructure contractor wants to send a precise request for a new credential, so that the timetable assistant keeps reaching the company's servers. The contractor needs to know whom to ask and what to ask for.

The credential is a connect token for a Claude Enterprise MCP tunnel, and someone with the Owner or Primary Owner role creates it in claude.ai. The request can say:

- Open the tunnel's page from **Organization settings > Tunnels** (https://claude.ai/admin-settings/tunnels).
- Create a token under **Connect tokens**. Each token needs its own name, so add the date to it.
- Send the token through the secrets manager. It is shown only once.
- Leave the old token active, because revoking it disconnects any install still using it.

If the page has no **Connect tokens** section, the tunnel is a research preview tunnel, and the upgrade guidance comes first.